A knowledge base that the next session builds on is where caught problems end up, according to the listing of one plugin for coding agents in the Claude marketplace. The logic errors, intent gaps and security flaws that the plugin finds while working alongside the agent feed that knowledge base. The plugin with this design is Verity by Codacy.